Looking up a banned member fails in a knitting pattern helper's prototype, because the code passes an ID beginning with `whe_` where a profile ID is expected.

A user profile event from organization webhooks (Claude API, beta) holds several IDs:

```json
{
  "type": "event",
  "id": "whe_4f2a9c1e7b3d5a8f0e6c2b9d1a7f3e5c",
  "created_at": "2026-10-15T17:02:41Z",
  "data": {
    "type": "user_profile.enforcement_action_opened",
    "id": "uprof_011CZkZCu8hGbp5mYRQgUmz9",
    "enforcement_action_id": "enac_011CZkZEq4TnWb7xLfRgPm2v",
    "organization_id": "org_011CZkZBj9RsYd3wNcHvKq6t"
  }
}
```

The top-level `id` identifies the event. The profile's ID is `data.id`, and the ID of the enforcement action, Anthropic's restriction or ban, is `data.enforcement_action_id`, which starts with `enac_`. `data.type` names the event type and `data.organization_id` names the organization.

The payload includes neither the profile nor the action, so details such as the reason come from `GET /v1/user_profiles/{id}` with `data.id`. Anthropic doesn't send these events, since their delivery isn't live, but the prototype can be built against this format.